# Worked Example: Debugging a Claude Code Telemetry Setup

A developer has enabled Claude Code telemetry, but Prometheus shows no data. She works through the Claude Code Troubleshooting Guide in Anthropic's `anthropics/claude-code-monitoring-guide` repository, whose setup pairs Prometheus with an OpenTelemetry (OTEL) collector.

She begins with the console test, which should print metric output directly in the console:

```bash
export OTEL_METRICS_EXPORTER=console
export OTEL_METRIC_EXPORT_INTERVAL=1000
claude -p "test"
```

Metrics appear, so she moves on to the collector. The command `curl -v http://localhost:4317` tells her whether the OTLP endpoint, the collector's address, is accessible. Next she echoes the three required variables. According to the guide, `CLAUDE_CODE_ENABLE_TELEMETRY` should be 1, `OTEL_METRICS_EXPORTER` should be `otlp` and `OTEL_EXPORTER_OTLP_ENDPOINT` should be the collector endpoint. Her exporter still reads `console` from the test, so she sets it to `otlp`.

With Prometheus still empty, she turns to the guide's metric collection checks. Running `docker-compose ps` shows whether the Docker containers are running, and `curl http://localhost:8888/metrics` verifies that Prometheus can reach the OTEL collector. The remaining item is a firewall issue blocking port 4317.

A colleague has a different symptom: his Claude Code became unresponsive after he enabled telemetry. For that case the guide suggests a clean installation:

```bash
npm uninstall -g @anthropic-ai/claude-code
npm install -g @anthropic-ai/claude-code
```

It also suggests clearing the cache and config with `rm -rf ~/.config/claude-code/` and restarting Claude Code with a fresh configuration.